**Troubleshooting: a per-command allow list in Anthropic Sandbox Runtime (srt) seems to do nothing**

`SandboxManager.registerCommandNetworkLists(commandId, ...)` attaches extra allowed domains to one wrapped invocation, identified by its `commandId`. The call can succeed while the list has no visible effect. These are the cases to check.

**The host is on the deny list.** A per-command entry cannot override a configured `network.deniedDomains` entry.

**Strict mode is on.** With `network.strictAllowlist` set, per-command entries are disregarded altogether.

**An external proxy is configured.** While `network.httpProxyPort` names an external proxy, the wrap gives that proxy no username, so connections arrive without an id. Registration still succeeds, noting the situation in a single line under `SRT_DEBUG`, and every connection is decided as if there were no list.

**The id contains non-ASCII characters.** The id travels in the proxy username, which holds 255 bytes. If a non-ASCII id's encoded form does not fit, the list is registered but never applied. Ids should be ASCII. Characters beyond the first 100 take no part, which is true of every attribution key.

**The entry is missing from the configuration output.** That is expected. Per-command entries stay out of `network.*`, so neither `getConfig()` nor `getNetworkRestrictionConfig()` displays them.

**A masked credential's scope did not change.** Its default `injectHosts` scope is `network.allowedDomains`, and a per-command entry does not enlarge it.

**The host matched but was refused when dialed.** A host allowed by a per-command list still faces the resolved-address check, which drops resolved addresses that fall in a denied set. Adding an IP literal to the per-command list creates no exemption from that check.